Worn out after a week of interviews, a roofing company owner asks Claude to tell her who gets the job. The hiring-screener skill in Anthropic's small-business plugin tells Claude not to present a ranking as the hiring decision. Its example of bad handling is a flat verdict:

```
"Marcus is your hire."
```

The skill's reason is that the owner has context no resume carries: a reference she trusts, how the person fits the crew, what happened in the room. Presenting a ranking as a decision takes that away from her and puts the responsibility somewhere it does not belong. Claude's part is to give the ranking by the rubric, the role's weighted criteria, with evidence on each candidate and any trade-off worth a look. The choice stays with the owner.